# How to create an external key on Claude Platform on AWS with curl

This procedure registers an AWS KMS key as an external key config (an organization-owned record that workspaces attach to for encrypting their data), using the Claude API's beta Create External Key endpoint on Claude Platform on AWS.

1. Set `AWS_REGION`, `AWS_ACCESS_KEY_ID`, `AWS_SECRET_ACCESS_KEY`, `AWS_SESSION_TOKEN` and `ANTHROPIC_AWS_WORKSPACE_ID` in your shell.
2. Sign the request with AWS Signature Version 4 (SigV4). On this platform it takes the place of the `Authorization: Bearer $ANTHROPIC_API_KEY` header that `api.anthropic.com` uses. In curl, `--aws-sigv4` sets up the signing and `--user` supplies the access key ID and secret access key.
3. End the `--aws-sigv4` value with the service name `aws-external-anthropic`, which is also the first part of the hostname.
4. Pass the session token in its own header, `x-amz-security-token`, alongside the key pair used for signing.
5. Describe the key in `provider_config` with `"type": "aws"` and its ARN in `kms_arn`.

```bash
curl https://aws-external-anthropic.$AWS_REGION.api.aws/v1/organizations/external_keys \
    -H 'Content-Type: application/json' \
    -H 'anthropic-version: 2026-10-21' \
    --aws-sigv4 "aws:amz:$AWS_REGION:aws-external-anthropic" \
    --user "$AWS_ACCESS_KEY_ID:$AWS_SECRET_ACCESS_KEY" \
    -H "x-amz-security-token: $AWS_SESSION_TOKEN" \
    -H "anthropic-workspace-id: $ANTHROPIC_AWS_WORKSPACE_ID" \
    -d '{
          "provider_config": {
            "kms_arn": "arn:aws:kms:us-east-1:111122223333:key/abcd1234-5678-90ab-cdef-000011112222",
            "type": "aws"
          },
          "user_profile_id": "uprof_01SDCCSbTxrXDpWc1phhtcfK"
        }'
```

Check `user_profile_id` before sending. A user profile represents one of your customers, and this field binds the key to that customer permanently. From then on, only a Workspace with the same user profile can attach the key. Leave the field out only for your organization's own key, never for a customer's.